An enterprise that runs Claude Code and captures responses through OpenTelemetry can switch the session quality survey back on. Anthropic's changelog for Claude Code lists this option under release 2.1.136, where it appears as a newly added way to re-enable that survey for such organizations. The control is an environment variable called `CLAUDE_CODE_ENABLE_FEEDBACK_SURVEY_FOR_OTEL`.